A developer proposes letting the Claude Messages API summarize old turns in an IT help-desk assistant whose troubleshooting chats run very long. The team keeps a reference sheet of each API feature it uses, and one column, data retention status, is still empty for this one.

The proposed feature is threshold compaction, a beta option on select models that writes a summary of older context when input tokens reach a set trigger. Its status under zero data retention (ZDR) is eligible, with one qualification: restrictions apply to Covered Models. The sheet should record both parts, since writing only "eligible" would drop the condition.

In practice, the developer checks whether the assistant's model is a Covered Model and reviews the restrictions if so. The feature itself is enabled with the `compact-2026-01-12` beta header and a `compact_20260112` edit in `context_management.edits`.